**Deciding which documents an ELA lesson needs in k12-lesson-plan-creation**

The ELA reference of Anthropic's `k12-lesson-plan-creation` skill (repository anthropics/k12-teacher-skills) gives Claude rules for choosing the documents that a lesson's `lesson.json` emits. These questions settle most cases.

*Is this a K-2 phonemic-awareness or oral-language lesson?* Lessons on RF.\*.2, RF.\*.3 phonics warm-ups and listening comprehension often have no `student_materials` document at all, because students are holding response cards or nothing. If that is the case, Claude should state it in two places: the Materials line of the lesson plan and the message to the teacher.

*Is the launch purely oral?* The anchor text or shared writing prompt is still registered as `shared.anchor_task`, with the `teacher` field describing how to introduce it or read it aloud. The `student` field, which would otherwise hold the task in the student's reading form, is set to null.

*Is this a reading or writing lesson for grades 3–12?* Then a `student_materials` document is emitted.

*Will the anchor text be reproduced?* A reproduced text receives a key of its own, such as `shared.passage`:

```
{type: "source_card", title, author, excerpt}
```

For a 3–12 reading or writing lesson, reproduction also triggers a second document, `source_packet`, whose only content is `from_shared:passage`.

*Did the teacher supply the text, or is it under copyright?* In either case it is not reproduced. The lesson plan names it by title, author and where it lives, both in Materials and in the phase of the lesson that uses it.